A beekeeping-journal app lets its agent hold season-long conversations about hive inspections. While sketching the architecture, the developer wonders how long the platform keeps those conversations and whether a scheduled cleanup has to be written.

In Claude Managed Agents (beta), sessions are stateful resources, and their transcripts persist until you delete them. Any cleanup the app wants is its own job: it deletes the transcripts it no longer needs.

Two eligibility facts go with this for the endpoints `/v1/agents`, `/v1/sessions` and `/v1/environments`. Managed Agents is not eligible for zero data retention (ZDR), with one exception: self-hosted Managed Agents under Legacy ZDR. It is also not eligible for HIPAA, and that status applies to all Managed Agents sub-features.